**What happens as the Anthropic access token nears expiry**

Shortly before a federated Anthropic access token runs out, the SDK needs an identity token again. A long-running service that reaches the Claude API through Okta should be ready to supply a newly issued Okta token at that moment, and not one that was stored once and kept forever. This repeated call applies in those Anthropic SDKs whose Workload Identity Federation option accepts a callable source of tokens, known as a token provider. In Python it is the function passed as `identity_token_provider`.